The terminal stays blank in a woodworking shop's cut-list helper. The lumber-lookup function fires and returns, so the agent is clearly working, but none of its explanation appears on screen.

That function is being executed by the Claude Managed Agents session tool runner (`client.beta.sessions.events.toolRunner`), which runs allowed custom tool calls and sends their results but does not show the agent's messages. The text arrives as `agent.message` events, and the developer's own TypeScript event loop has to print it:

```typescript
for await (const event of stream) {
  switch (event.type) {
    case "agent.message":
      for (const block of event.content) {
        if (block.type === "text") process.stdout.write(block.text);
      }
      break;
  }
}
```

`stream` comes from `client.beta.sessions.events.stream(session.id)`, opened before the user message is sent. Each event's `content` is a list of blocks, so the code checks for type `"text"` before writing `block.text`. This loop runs beside the runner.